A freelance developer named Tomás wants a morning summary of client chat and pull requests, but he refuses to rent another machine that he would have to keep running.

The Daily brief quickstart in anthropics/claude-quickstarts avoids that machine. It runs on Claude Managed Agents, the agents that Anthropic runs for you, as a scheduled deployment, so there is no server to keep alive. The agent, its sandbox, its schedule, its memory, its spending cap and its credential vault are defined in six files and applied with `ant apply`, a command of the `ant` CLI. They live in `agents/daily-brief/`: `agent.md` holds the model, tools and run steps, `deployment.md` holds the schedule, time zone and budget, `environment.yaml` holds the sandbox's network allowlist, the `memory_store_*.yaml` files define preferences and state, and `vault.yaml` defines the vault. Tomás runs `agents/setup.sh`, which applies them.